**Paused tool calls keep stalling my Claude Managed Agents runs. Can I write a little loop that approves whatever is waiting?**

No. Never answer `allow` to every paused call. The pauses come from the `auto` permission policy, which is set on the agent toolset under the `managed-agents-2026-04-01` beta like this:

```json
{
  "type": "agent_toolset_20260401",
  "default_config": { "permission_policy": { "type": "auto" } }
}
```

With `auto`, a tool call can stop and wait for your approval, and you answer it with `allow` or `deny`. If someone is watching the run, that person can decide on each call. If nobody is watching, have your loop answer `deny` instead, so that a paused call doesn't go ahead without anyone having looked at it.